A log analysis product has a session that looks busy long after an error, yet produces nothing. Hours later, it finally fails.

Claude Managed Agents (beta) with async tools lets the server pause scripts, which make the agent's tool calls, when the agent has a lot of unread output. This can happen after a stop other than the budget. Unless a call waits on you, the primary thread then stays `running` until you send a message or an interrupt. After a few hours with neither, the server sends a `session.error` event and the thread goes idle with `retries_exhausted`.

In two cases the server ends the paused scripts instead. One is a subagent's thread. The other is the primary thread after an `exhausted` error from outside a model request, the stop at which a message ends scripts. That error is a `session.error` whose `retry_status` type is `exhausted`.